A regional sales manager has a question about whether he can sign a customer's form and never knows which lawyer to email. The lawyers, for their part, answer the same simple questions every week. Harvey Intake, an artifact (an interactive tool shared in Claude) that Harvey built for the Claude for Legal gallery, gives business users like him a single place in Claude to send legal questions and requests. It splits them two ways. Routine questions are answered from Legal's own guidance held in Harvey. Everything else is routed to a lawyer, and that lawyer's reply returns to the business user in Claude, in the same place the question was asked.